**Q: Why is there no git status snapshot in my Agent SDK session? I never disabled it.**

Check which prompt the session uses. Claude Code starts a session without the git status snapshot in three cases:

- **The minimal default prompt**, which applies when you don't set `systemPrompt` in TypeScript or `system_prompt` in Python.
- **A custom `systemPrompt`**, meaning a prompt you wrote yourself in place of the `claude_code` preset.
- **A custom main-thread agent** that has its own prompt.

In those setups the snapshot is absent without any setting on your part. Don't assume that all git context is gone with it: the built-in commit and pull request instructions are in the Bash tool's description and still arrive with a custom prompt, unless you set `includeGitInstructions` to `false` or `CLAUDE_CODE_DISABLE_GIT_INSTRUCTIONS=1`.